**Leftovers from the OpenSSH client on Windows**

After a Windows device has used its OpenSSH client with Claude Desktop, it may hold passwords that were saved, hosts that were added to the user's `known_hosts` file, and key files whose access lists were made stricter. An administrator who returns the device to the app's built-in SSH client will find all of these still there. No rollback of that data comes with setting `sshTransport` back to `builtin`.